**Screen reader navigation in the Claude Code VS Code chat panel**

The Claude Code VS Code chat panel offers screen reader users three ways to move through a conversation. Heading navigation jumps between turns, because each prompt and its reply has a hidden heading labeled with the prompt that started it. Pressing `Tab` until focus reaches the conversation lets you read at your own pace. **Claude Code: Focus Last Message**, run from the Command Palette, goes to the newest message or a waiting permission prompt; it needs extension v2.1.268. Screen reader support itself starts at v2.1.236.